Two teammates share one remote agent session. Priya started it with her own hooks, and Jonas joined later from a second client with a different set. Jonas cannot work out why his hooks never run.

The `hooks_applied` field of `SDKControlInitializeResponse` in the TypeScript Agent SDK (v0.3.238 or later) explains it. When an `initialize` request carries hooks, the value depends on whether the request is the first one and on how a repeated one arrived:

* `true` for a session's first initialize.
* `true` for a repeated initialize sent over the CLI's stdin, in which case the new hooks replace those registered earlier.
* `false` for a repeated initialize sent to a remote session, meaning Claude Code ignored the hooks.

Jonas's client gets `false`. A second client that joins a remote session can't replace the hooks the first client registered, so Priya's hooks stay in force.